An investment firm deciding where to start with Claude can follow five steps in order: "Pick one process," "Record the baseline," "Build the eval and write the skill," "Connect the systems and name the owners," and "Move up a stage when the evals say so." After the fifth step, the firm picks its next process. Anthropic lays out this sequence in its guide "The AI investment firm."